**`compaction_limit_reached_error` (Claude Managed Agents, beta)**

`compaction_limit_reached_error` is an error type on `session.error` events in the Claude API's beta Managed Agents sessions. Compaction is the summarization of a session's context. This error means that the context was compacted the maximum number of times in a row while the model produced neither a message nor a tool call, so the turn was stopped. It does not indicate a failed request. The error object holds `type`, `message` and `retry_status`.